**I believe the Zoom Video SDK for Web emits an event with a simple on/off value when screen-share audio changes. True?**

True. The event is `share-audio-change`, and it fires when the share audio state changes. Share audio is the system or tab audio sent along with a screen share. The payload is `{ state: 'on' | 'off' }`, with both values in lowercase.

```javascript
client.on('share-audio-change', (payload) => {
  console.log('Share audio:', payload.state);
});
```

Another screen-share event, `active-share-change`, also has a `state` field, but its values are `'Active'` and `'Inactive'`, and it reports someone starting or stopping a share. Both events are listed in the key events table of the partner-built Zoom plugin's screen-share guide.